**Q: I spend a lot of my week wiring hospital systems together so they can share records. Does Claude Code have anything built for that kind of work?**

Yes. The FHIR Developer agent skill is made for this. It is an agent skill for Claude Code, meaning an add-on that supplies specialized knowledge for a particular kind of task. Its purpose is to help Claude Code connect healthcare systems faster and with fewer errors, which improves the interoperability of medical data (the ability of separate systems to exchange it). The skill does this by giving Claude Code knowledge of HL7 FHIR R4, a standard for healthcare data exchange. You install it in Claude Code as the plugin `fhir-developer` from the `healthcare` marketplace.